**Q: I hold several patents. I'm worried that contributing to the Anthropic SDK for Rust licenses my whole portfolio to Anthropic. Does it?**

No, the grant is narrower. Section 3 of the SDK's Individual Contributor License Agreement v2.2 has you grant Anthropic, PBC and recipients of software it distributes a perpetual, worldwide, non-exclusive, no-charge, royalty-free patent license, irrevocable except as section 3 itself states. It permits them to make, have made, use, offer to sell, sell, import, and otherwise transfer the Work, meaning the products Anthropic, PBC owns or manages. The license applies only to patent claims licensable by you that are necessarily infringed by your Contribution alone, or by its combination with the Work to which it was submitted. Claims that don't meet that test are outside the grant.